**Q: The POST to swap my Linked billing code for tokens hung until it timed out. Authorization codes are single-use, so the customer has to start over, correct?**

Not at this point. After a timeout on the code exchange at `https://auth.claude.com/v1/oauth/token`, send the same code once more. Do it promptly, since the code expires 5 minutes after it is issued.

A timeout differs from an explicit error in the Linked billing beta of Claude Platform OAuth. If the exchange returns `unauthorized_client`, look at your app's configuration: usually the app has no operator service account, has no default workspace, or its workspace is archived. An `invalid_grant` response points to a wrong redirect URI, a wrong PKCE verifier, or an expired or already used code.